**Right-sizing compute and locating build outputs**

To control CI/CD costs, a team can ask Claude which of its resource classes are underused and right-size its compute from the answer. To retrieve build outputs, the team can have Claude list the artifacts its builds produced rather than search the UI for them. Both tasks count as pipeline health and efficiency work supported by the CircleCI MCP Server, a remote server that CircleCI hosts and that is offered on the Claude marketplace.